Encryption at rest for Claude Code data depends on which model provider you use. On the Anthropic API, data is protected by infrastructure-level disk encryption with AES-256. Enabling Zero Data Retention (ZDR) goes further and means no server-side persistence. ZDR is available to qualified accounts for Claude Code on Claude for Enterprise. It is not part of the standard Enterprise plan, and your account team enables it per organization after confirming eligibility.